A recruiting platform wrote a cron rule that holds bulk résumé summaries until after midnight. The developer feared that a hundred background agents would use up the turn slots that recruiters need for daytime conversations on the same self-hosted Claude Managed Agents server.

The bulk job uses dynamic workflows, a beta feature in which an agent writes a script that starts many agents and combines their results. Those workflow agents don't draw on the server's allowance for other turns. With the default `scheduler.max_concurrent_turns`, each server runs up to 128 workflow agents at once on top of its 128 other turns, so turn slots are no reason to keep the midnight rule.

Hardware still needs attention. If runs often approach 128 agents, give each server 4 vCPUs and 8 GiB of memory, plus 1 GiB if the Files API is in use.